`limit`, `page` and `next_page` control pagination on the Compliance API's List remote sessions endpoint, `GET /v1/compliance/apps/sessions/remote`. `limit` caps the sessions per page, with a default of 100, a minimum of 1 and a maximum of 500. Pagination is forward-only: send the response's `next_page` value back as `page`, and stop once `next_page` is null. Treat the token as an opaque string and do not parse it, because its format may change without notice.

```http
GET /v1/compliance/apps/sessions/remote?limit=500&page=<next_page value>
```